**Our listings are a mess, and we learn about low stock too late. I'd assumed a merchant assistant would only answer analytics questions. Am I wrong?**

For the merchant agent in Claude for commerce, an open-source blueprint that you fork and adapt, yes. It presents a daily digest of what needs attention, including low stock, slow movers, and order exceptions. It improves listing content and fixes catalog data, working from material that the operator supplies. It recommends price changes and promotions within the store's guardrails and shows a margin preview. It also drafts marketing campaigns with audiences, placements, and budget. Any write that it proposes is only staged, and it applies after a person approves it outside the conversation.